**Troubleshooting: Claude answers without earlier reasoning that came from another account**

*Symptom.* You continue a conversation whose history contains thinking blocks, the reasoning Claude returned on earlier turns. A different account produced some of those blocks. The request succeeds, but the model's answer doesn't draw on that reasoning.

*One possible cause.* If the account that produced a thinking block is no longer in good standing, the API can drop the block. No error results from this drop. The request completes, and the model replies without what the block contained.

*Check the model you called.* The rule depends on the model the request goes to. It covers requests to these models:

* Claude Fable and Claude Mythos models
* Claude Opus 5.6, Claude Opus 5.5, and Claude Opus 5
* Claude Sonnet 5.6 and Claude Sonnet 5.5
* Claude Haiku 5.5

*Don't rule it out on Claude Opus 5.* Preserved thinking, the feature that determines which returned thinking blocks a model can use, is supported on nine models: Claude Fable 5.2, Mythos 5.2, Fable 5.1, Mythos 5.1, Opus 5.6, Opus 5.5, Sonnet 5.6, Sonnet 5.5, and Haiku 5.5, with availability varying by platform. Claude Opus 5 is missing from those nine, which can suggest that the account-standing rule skips it. It doesn't, and a request to Claude Opus 5 can lose a block for this reason.

*Where to look.* The response's `input_transformations` field lists thinking blocks that the API dropped or let through.